**The telemetry destination path in the Claude API**

`/v1/organizations/telemetry_destinations/{destination_id}` addresses one telemetry destination, an OpenTelemetry destination registered for the organization, and accepts three methods. `GET` reads the destination's configuration, state and most recent delivery results. `POST` changes its settings, its state or which workspaces it covers. `DELETE` deletes the destination along with its workspace list.

```
GET /v1/organizations/telemetry_destinations/{destination_id}
POST /v1/organizations/telemetry_destinations/{destination_id}
DELETE /v1/organizations/telemetry_destinations/{destination_id}
```